**I tested my client in this terminal earlier. Can I run the Compose restart from it too?**

*Chatty background: I exported a base URL and a key to try requests against our self-hosted Claude Managed Agents stack, and now I'm enabling the Files API.*

Clear those variables first. When `ANTHROPIC_BASE_URL`, `ANTHROPIC_API_KEY` or `ANTHROPIC_AUTH_TOKEN` is set in the terminal that runs Docker Compose, Compose hands the value to your server, and the server then uses it for its model calls. Your leftover client settings would end up steering the server. Run this before any Compose command in that terminal:

```bash
unset ANTHROPIC_BASE_URL ANTHROPIC_API_KEY ANTHROPIC_AUTH_TOKEN
```